**Can I fetch the advisor's output from Anthropic later, after the response has come back?**

*I assumed that a server-side feature keeps a copy somewhere. Does that affect data retention terms?*

There is no stored copy. With Claude's advisor tool (beta), in which an executor model consults a stronger advisor model during generation, the advisor model's output is returned in the API response, and nothing is stored server-side after the response. Whether you can read the returned advice depends on the advisor: `claude-opus-5-6` returns it encrypted, while `claude-opus-4-8` returns advice that your application can read.

On retention, the advisor tool is eligible for zero data retention (ZDR). That eligibility has a condition: restrictions apply to Covered Models.